When looking for the Claude mobile app in a store, the listing name to find is Claude by Anthropic. In the App Store, that listing is the app known as Claude for iOS. In Google Play, the listing with that name is Claude for Android. Each of these apps lets a user permanently delete their Claude account through its Profile option.